# Code review: a custom tool handler for Managed Agents in C#

This handler was submitted for a Claude Managed Agents stream loop (beta C# SDK, `client.Beta.Sessions.Events`). A custom tool is executed by the client. `Approve` is the author's approval function, `Confirm` sends an allow or deny confirmation, `Run` executes the tool and sends its result, and `permission` is `e.EvaluatedPermission?.Raw()`.

```csharp
case BetaManagedAgentsAgentCustomToolUseEvent call:
    if (permission == "ask")
    {
        bool allowed = Approve(call.Name, call.Input);
        await Confirm(call.ID, allowed);
        if (allowed) await Run(call);
    }
    else await Run(call);
    break;
```

**Running straight after confirming.** A confirmation that is still queued can be dropped. Hold the call in a dictionary keyed by its ID and run it once the server's echo shows a `ProcessedAt` and the result "allow".

**The `else` branch.** It executes denied calls and calls with unknown permissions. Only "allow" runs immediately. The server answers "deny" itself, and any other value should throw.

**Event order.** The server's result for a call may reach you ahead of the call, so finished IDs need tracking.

```csharp
Dictionary<string, BetaManagedAgentsAgentCustomToolUseEvent> approved = [];
HashSet<string> closed = [];

// inside switch (e.Value)
case BetaManagedAgentsAgentCustomToolUseEvent call when !closed.Contains(call.ID):
    if (permission == "allow") await Run(call);
    else if (permission == "ask")
    {
        bool allowed = Approve(call.Name, call.Input);
        if (allowed) approved[call.ID] = call;
        await Confirm(call.ID, allowed);
    }
    else if (permission != "deny")
        throw new InvalidOperationException($"Not running {call.ID}: its permission is '{permission}'");
    break;
case BetaManagedAgentsUserToolConfirmationEvent echo when echo.ProcessedAt != null:
    if (approved.Remove(echo.ToolUseID, out var confirmed) && echo.Result == "allow") await Run(confirmed);
    break;
case BetaManagedAgentsUserCustomToolResultEvent result:
    approved.Remove(result.CustomToolUseID);
    closed.Add(result.CustomToolUseID);
    break;
```

The last case also clears the call from `approved`, because a call with a result must not run.